**Is a schema-valid file path safe to write to?**

*My Claude API tool, written in Python, saves files. I already validate its input against the tool's `input_schema`, and `path` passes as a string. Can I write straight to it?*

No. Schema validation is not path validation: it confirms the shape of the input and says nothing about where the path leads. A `path` supplied by the model is untrusted output, so confine it to a project root before the tool writes anything. One way is to resolve the path and refuse whatever lands outside the root:

```python
from pathlib import Path

ROOT = Path.cwd().resolve()

target = (ROOT / path).resolve()
if not target.is_relative_to(ROOT):
    raise PermissionError("path is outside the project root")
target.write_text(contents)
```